**Which controls come with Enterprise Data Controls, and do all of them work on every platform?**

There are two, and one carries a platform condition. You can use a customer-managed key (CMEK), an encryption key in your own key management service. On Claude Platform, meaning the Claude API set up in the Claude Console, you can also turn off Anthropic Human Review, the review of automated safety monitoring findings by a small Anthropic team.

Enterprise Data Controls is for workspaces that are eligible for Enterprise Frontier Safeguards (EFS, in beta) but use Anthropic-managed storage instead. Anthropic still stores your Sealed Safety Data (encrypted prompts, responses, and model reasoning) in this setup, so it isn't EFS and isn't Zero Data Retention (ZDR). Attaching a key is permanent and turns off some features.